**Could Anthropic, or one of our own admins, hard-delete versions under `slab/`?**

*I'm reviewing permissions on our EFS bucket and want to know what stops a permanent delete.*

Neither can, under two conditions: versioning stays on, and the bucket policy keeps its `NobodyHardDeletesSlabVersions` statement. In a customer-owned Amazon S3 bucket for Enterprise Frontier Safeguards (EFS, in beta), that statement denies `s3:DeleteObjectVersion` under `slab/` to every person and role, including Anthropic's. With both conditions met, the lifecycle rules are the only thing that can permanently delete an object version under `slab/`.

Anthropic can't lift the protection through its roles, because those roles can't change the bucket policy, versioning or the lifecycle rules.